**Truncating and formatting dates when BigQuery is involved**

Truncating a date to its month in BigQuery reverses the argument order that three other dialects use. Redshift, Snowflake and PostgreSQL write `DATE_TRUNC('month', created_at)`; BigQuery writes `DATE_TRUNC(created_at, MONTH)` with no quotes on the unit, and `TIMESTAMP_TRUNC(created_at, HOUR)` follows the same pattern. Producing a year-month-day string differs as well:

```sql
TO_CHAR(created_at, 'YYYY-MM-DD')                 -- PostgreSQL, Snowflake
FORMAT_DATE('%Y-%m-%d', date_column)              -- BigQuery
FORMAT_TIMESTAMP('%Y-%m-%d %H:%M:%S', ts_column)  -- BigQuery
```

Each of these forms appears in the dialect reference of the sql-queries skill, which ships with the Data Analyst plugin in anthropics/knowledge-work-plugins.